**Feedback loop: prerequisites and infrastructure**

A feedback loop for Claude, meaning a way for the session to verify its own work, has no prerequisites in Claude Academy's AI-native SDLC playbook. It does need some infrastructure: a test suite and a build, each of which runs locally with one command. UI work adds a further requirement that the playbook calls crucial. Claude must be able to see the result, through either a browser tool or a screenshot utility wired in via MCP, the open standard.